`read:connectors` exposes four things through the beta Connectors API: the organization's connectors, what each custom role allows on them, connector requests from members, and blocks. Its write partner on an Enterprise Admin API key does not mirror the name. It is called `write:connector_requests`, and it approves or denies requests and sets or removes blocks.